**Q: Our PHP service sometimes gets a fallback model's answer with no `fallback` block in it, while the Python service always has one. Bug?**

A: That's a real difference between the two Claude SDKs. For non-streaming calls, the client-side refusal fallback middleware (beta) normally returns a message that opens with one `fallback` block per handover from a refusing model to the next, and the message's `usage` belongs to the last request. That's what Python gives you. The PHP SDK adds a `fallback` block only for a retry that carried a credit token, and in that case it fills `usage.iterations` too. A PHP retry sent without a token therefore leaves no block, so don't use the block's absence as proof that no fallback happened.